**We're retiring our Claude Code `managed-settings.json` in favor of the Enterprise Admin Console. Do I delete the files first so nothing clashes?**

No, the order is the reverse. Move the settings into the console first, and remove them from developers' computers later, after you turn on sign-in from Claude Code. Console settings reach a developer only while they are signed in to your organization. The same order holds whether your managed settings live in `managed-settings.json`, an MDM profile, or a registry policy. As you enter values, remember that the fields on the **Desktop 3P** pages also apply to Claude Desktop, so check that each value works there too. If your computers have no Claude Code managed settings, there is nothing to move.